When a desk's fills, latencies or P&L look wrong, someone has to collect the evidence and work out which causes are most likely. An agent can do both steps, drawing on logs, tick data and configuration under read-only access. Anthropic lists this among the front-office uses of Claude in its guide "The AI Investment Firm", calling it investigating execution problems.